`chat_channel:write:admin`, labeled "View and manage all users' team chat channels", is a Zoom classic OAuth scope that includes the same channel management APIs as `chat_channel:write`. The Zoom plugin's reference in Anthropic's knowledge-work-plugins repository shows seven more under it: Get retention policy of a channel, Update retention policy of a channel, List account's public channels, List the members of a mention group, Invite channel members (Groups), List channel members (Groups), and Remove a member (group).